Hands-free mode is the default of the two ways to talk in Claude's voice mode (beta); the other is push-to-talk mode. In hands-free mode, Claude listens continuously and responds to natural pauses in the user's speech. The user just starts talking, and Claude answers when a thought is finished. Hands-free mode works best in quiet environments.